Copying from her notes, the developer of a Claude-based car-rental damage-report drafter types `anthropic-org-org_` followed by a long ID onto a Google Cloud key, then pauses at the doubled "org".

Her doubt is justified. For Claude's customer-managed encryption keys (CMEK), a label ties the Google Cloud KMS key to one Anthropic organization, and it has an exact form:

```text
Key:   anthropic-org-<ORGANIZATION_UUID>
Value: true
```

`<ORGANIZATION_UUID>` is the Anthropic organization ID written in lowercase, with the `org_` prefix removed. She can copy the ID from either of two places: the Organization page in the Claude Console settings, or the **Organization and access** page under **Organization settings** in claude.ai. Verification in Claude fails unless the key carries this label set to `true`, so she drops the prefix and checks the letter case before saving.